To see each message of a tool-using exchange with Claude while the Python SDK runs the tools, loop over a runner object with an ordinary `for` statement. The object is built from a model ID, a token limit, the messages, and the `@beta_tool`-decorated functions themselves (`get_weather` and `calculate_sum` below).

```python
client = Anthropic()

runner = client.beta.messages.tool_runner(
    model="claude-opus-5-6",
    max_tokens=1024,
    tools=[get_weather, calculate_sum],
    messages=[{"role": "user", "content": "What's 15 + 27?"}],
)
for message in runner:
    print(message)
```

The method that returns it is `client.beta.messages.tool_runner`, a beta feature.